Field technicians ask a maintenance assistant for repair steps. The assistant calls the company's parts-catalog tool, gets back the address of a manufacturer's service bulletin, and needs to read that bulletin before it answers. The developer's first idea is to forward every address that the tool returns, automatically.

For a Claude Managed Agents session with async tools (beta, header `managed-agents-2026-04-01`), forwarding is only the second of two steps. A URL in a custom tool's result might not count as one that appeared in the session, so when the agent must retrieve it with web fetch, the developer does this:

1. Check that the URL is one that the application expects, for example a page on a known manufacturer's site.
2. Send the URL to the session in a `user.message` event.

The order matters: the check comes before the message, and an unexpected address doesn't get sent.